**Q: Can I stop Claude Code from using its Explore and Plan subagents? And would that remove all the built-in subagents?**

On Claude Code v2.1.198 or later, set the environment variable `CLAUDE_CODE_DISABLE_EXPLORE_PLAN_AGENTS` to `1`. That disables the built-in Explore and Plan subagents, and Claude explores with its search tools or the general-purpose subagent in their place.

```bash
export CLAUDE_CODE_DISABLE_EXPLORE_PLAN_AGENTS=1
claude
```

It doesn't remove all of them, since the general-purpose subagent remains available. If your goal is to remove every built-in subagent type in the Agent SDK or in non-interactive mode, a different variable does that: use `CLAUDE_AGENT_SDK_DISABLE_BUILTIN_AGENTS` instead.